Agent definitions for a mobile-app agency's code reviewer live in a Git repository, and a CI job pushes them on every merge. Nobody edits the reviewer any other way. Even so, the job fetches the current version number before each push, and the developer wonders whether that step is needed.

It isn't. In Claude Managed Agents (beta), `version` is optional on an agent update. When it's left out, the update applies whatever the agent's current version is. That fits a declarative apply loop that owns the agent, which is what this CI job is. In Python:

```python
unconditional_agent = client.beta.agents.update(
    agent.id,
    description="Writes and reviews code.",
)
```

The cost is silent overwriting. If two concurrent updates set the same field or the same `metadata` key, the later value is kept and neither caller sees an error. For interactive callers, supplying `version` remains the recommended default.